**Customizing a plugin skill in Claude Cowork**

A plugin skill in Claude Cowork, such as `/competitive-brief` from the Product Management plugin, is a starting point. You can customize it with your own practices and expertise, or save what you have done as a skill of your own. One prompt covers both options:

```
Make what we've done in this task so far into a skill, or edit the /competitive-brief skill with my feedback.
```

After a few minutes of conversation, the skill runs with your standards from then on.